The plan looked harmless to the reviewer at a local-news digest service. It added a new agent, destroyed the old one, and updated the morning deployments to reference the new agent, all in one apply. Nothing in the output mentioned losing a deployment.

She should reject it anyway. With the Anthropic Terraform provider, destroying an agent, or replacing it, permanently archives every one of that agent's deployments, and `terraform plan` gives no sign of this. Repointing the deployments in the same apply doesn't save them, because Terraform by default destroys the old agent first.

The safe route takes two applies. The first adds the new agent, changes each deployment's `agent` argument (and `version`, if set there), and turns off the old agent's deletion protection. Only after that succeeds does a second apply remove the old agent's resource block.